**Q: Do I need a particular MCP transport to get subscriptions? I assumed some transports only handle simple request and reply.**

That assumption doesn't hold for the Model Context Protocol (MCP) specification, revision 2026-07-28. A transport is the layer that moves JSON-RPC messages between client and server, and every transport carries all of the core message patterns: Request and Response, Multi Round-Trip Requests, and Subscribe and Notify. A `subscriptions/listen` stream is therefore available on any of them, and so is the exchange in which a server returns an `InputRequiredResult` to ask for client input. Transports differ from one another only in how messages are framed and delivered, so your choice of transport doesn't decide which patterns you can use.